**Faster test runs without skipping tests**

An accounting software team wants its Claude Opus 5.6 coding agent to move faster, but worries that "hurry up" will make it drop tests. Anthropic's reminder for slow commands, sent as a system message, asks for speed while keeping coverage. It opens this way:

```text
One of your commands was slow. From now on, make slow commands finish sooner. Still run every test and check you normally would, just as often, including the slow ones. Split slow commands, such as test suites, into parts that don't depend on each other and run them at the same time in one tool call. When you write a script to check or measure something, make it finish in about a minute, unless you need a longer run to get a reliable answer.
```

The savings come from running independent parts concurrently and from shorter checking scripts. Longer runs remain allowed where reliability requires them. The full reminder continues with safeguards against risky shortcuts.